**What adding `allowed_callers` to a tool does**

The tool definition field `allowed_callers` names the contexts that can call a tool on the Claude API. Listing the code execution caller turns on programmatic tool calling for that tool: Claude writes Python that calls it inside a code execution container. The request's `tools` list must also hold the code execution tool, version `code_execution_20260120` or later, and the model must support the feature, as `claude-opus-5-6` does.

```python
tools = [
    {"type": "code_execution_20260120", "name": "code_execution"},
    {
        "name": "query_database",
        "description": "Execute a SQL query. Returns a list of rows as JSON objects.",
        "input_schema": {
            "type": "object",
            "properties": {"sql": {"type": "string"}},
            "required": ["sql"],
        },
        "allowed_callers": ["code_execution_20260120"],
    },
]
```